**Is this machine's operating system new enough for Claude Code?**

A machine meets the operating system requirement if it runs Ubuntu from 20.04 onward, Debian from release 10, Alpine Linux from 3.19, macOS from 13.0, Windows 10 from version 1809, or Windows Server from 2019. Those are the minimum versions on which Claude Code is supported. A laptop still on macOS 12, or a server on Ubuntu 18.04, falls below the listed minimum, while one on Debian 10 or Windows Server 2019 sits exactly at it.